An office manager at an architecture practice says she asked for a newly hired draftsperson to be invited to the firm's Claude organization. She has no admin rights, the new hire has received nothing, and the administrator can't remember seeing the request.

The Claude Compliance API can show whether it was submitted. When a non-admin member submits an invite request for a new organization member, the activity feed records `end_user_invite_requested`. The administrator, or a developer working for him, filters the `GET /v1/compliance/activities` endpoint on that type:

```http
GET /v1/compliance/activities?activity_types[]=end_user_invite_requested
```

The activity marks the submission of the request by a non-admin member. Because a page of results can contain fewer than `limit` activities while `has_more` is `true`, he should page until `has_more` is `false` before concluding that no request exists.